A finance analyst drafting a budget memo needs a number for how much more work one person can finish with AI help, and must say exactly where the number comes from. Anthropic's case study of Jane Street, a global trading firm that uses Claude, offers a figure with clear limits. One Jane Street researcher estimated completing about 50% more analysis than a year earlier. It is a single person's estimate and an approximate one, so the memo should not present it as a firm-wide measurement. The case study describes the effect as more studies, tested faster. It gives the figure while explaining that Jane Street researchers supervise teams of agents that analyze code, monitor training runs and process results.